**YouTrack plugin for Claude: tools that create and change issues**

The YouTrack plugin, a Claude marketplace listing that connects Claude to YouTrack, includes seven tools for creating and changing issues and one for logging time. The issue tools are:

- `create_issue`
- `create_draft_issue`
- `update_issue`
- `add_issue_comment`
- `change_issue_assignee`
- `link_issues`
- `manage_issue_tags`

Time logging uses `log_work`. These tools line up with the listing's description, which says Claude can create and update work, manage assignees, links, tags and comments, and log time.